**Q: How do I reset the chat or exit in the Python MCP tutorial client? Does one bad query kill the session?**

The command-line chat of the Python client from the Model Context Protocol (MCP) tutorial understands two commands. Type `clear` to forget the current conversation and start a new one, or type `quit` to exit. Pressing Ctrl-C stops the client at once.

A failing query doesn't end the session. The chat loop catches the exception, prints the error and prompts you for the next query. It also drops the failed query from the conversation history, so a follow-up doesn't send it again.